After switching some workloads to US-only inference, a developer may want to check how many tokens and how much spend landed in each geography. Claude Platform's data residency feature routes a request either to US-based infrastructure (`inference_geo: "us"`) or to any available geography (`inference_geo: "global"`, the default). Splitting consumption and cost along that line is a job for the Usage and Cost Analytics API, which reports both by inference geo.